Before recommending an add-on to his colleagues, a data analyst at a logistics firm wants to know exactly what actions it exposes. His team needs more than lookups, because they also build charts and dashboards from their Metabase data.

The Metabase listing in the Claude Marketplace names 11 tools:

- `search`
- `get_table`
- `get_table_field_values`
- `get_metric`
- `get_metric_field_values`
- `construct_query`
- `execute_query`
- `query`
- `visualize_query`
- `create_question`
- `create_dashboard`

The list answers his concern by name. Two tools refer to tables and two to metrics, with a field-values tool in each pair. Four carry "query" in their names: `construct_query`, `execute_query`, `query` and `visualize_query`. The last two, `create_question` and `create_dashboard`, begin with "create". The remaining tool is `search`. He can check the full set at claude.com/marketplace/plugins/metabase, where the listing is described as "Query and explore your Metabase data".